**Q: I read the blog post about building a CI on-call with Claude and found the oncall-kit repo. It keeps mentioning "skills". Are those just markdown instruction files?**

Yes. In Anthropic's On-Call Kit, a skill is a markdown instruction file that tells Claude how to do one job, such as triaging an alert or writing a handoff. Teams review and change skills the way they review and change code.

The repository is the kit behind that post, which is at claude.com/blog/ai-ci-cd-on-call. It contains the playbooks, the templates, and a guided setup that drafts those playbooks from your team's own incident history.